**Why tool-using agents accumulate context, and what compaction removes**

An agent built on the Anthropic Python SDK tool runner (`client.beta.messages.tool_runner`) works in turns: Claude calls a tool, the result joins the conversation, and the next request goes out. With each tool use, the entire conversation history is sent to Claude again, including every earlier tool result. Input tokens per request therefore grow linearly. In the Claude Cookbook tutorial "Automatic context compaction" (November 24, 2025), a support agent handling five tickets without compaction began at 1,537 input tokens on turn 1, reached 9,475 on turn 37, and consumed 204,416 input tokens in total.

Running such a workflow without compaction causes five problems:

1. Token use grows linearly from turn to turn.
2. Material from earlier tasks stays in context and pollutes later ones.
3. Costs compound as old data is resent.
4. Responses slow down because massive contexts take longer to process.
5. The conversation eventually risks hitting the 200k token context window.

Most of the accumulated text has no further use. Once a ticket is finished, the agent needs only a brief record that it was resolved, along with its category and priority. The full classification result, the knowledge base search and the drafted response can be discarded.

Context compaction does this automatically by replacing the history with a model-written summary once a token threshold is exceeded. The SDK-based form is switched on by adding a `compaction_control` parameter to the tool runner, and the rest of the workflow stays as it was. It suits older models and cases where a different, cheaper model should write the summary. For Opus 4.6, server-side compaction is recommended instead, and it needs no SDK-level configuration.